**`tool_choice` types `any` and `tool` on models without forced tool use**

`tool_choice: {"type": "any"}` and `tool_choice: {"type": "tool", "name": "..."}` are the Claude API's forced tool use settings. Claude models that don't support forced tool use reject both, and the token counting endpoint rejects them too. The result is a 400 `invalid_request_error`:

```text
tool_choice: type "tool" and "any" are not supported for this model.
```

Those models still accept two types: `auto`, which is the default, and `none`.